**Our account managers want readable briefings and our data team wants JSON. Do I have to pick one for my Claude Agent SDK agent?**

You can serve both groups. Anthropic's agent-sdk-workshop notes that many production agents support prose and JSON output together, and it names two ways to do so. One is a `--format json` flag on your agent that selects JSON when the caller asks for it. The other is a separate "export" sub-agent, a helper agent whose job is to convert the prose briefing into the structured shape. Either way, people keep the prose that suits human review, and pipelines get the JSON that suits automation.